**Granting folder trust with no dialog so an MCP helper can run**

Claude Code holds back the `headersHelper` command of a project `.mcp.json` or local-scope MCP server until the project folder is trusted, which normally means accepting a trust dialog. You can grant that trust by editing a file instead, which suits `claude -p` and SDK sessions. Open `~/.claude.json`, find or add the entry under `projects` for the folder Claude Code keys the trust on, and set the flag there to `true`. Written as a path, the flag is `projects["<path>"].hasTrustDialogAccepted`.